**Q: I've run plenty of test audits. Surely in a TestDino audit Claude can draft the report headings and a rough score while it waits on the server?**

It is told not to. The `testdino-audit` skill in the TestDino plugin, which handles explicit TestDino audits of Playwright test code, has Claude fetch the audit context from the TestDino MCP server first, and says: "Do not write findings, score, or headings before this returns." Headings are named alongside findings and the score. The fetch itself is read-only. With the current tools it is `get_audit_report` with `action: "context"`. With the legacy tool it is `test_audit` with `action: "analyze"` and no `score`.